An application with a big or intricate system prompt may find Claude Opus 4.8 thinking more frequently than desired. A prompt instruction can steer this. Tell the model that thinking adds latency, that it belongs only where it meaningfully improves answer quality (typically multistep reasoning problems), and "When in doubt, respond directly." This works because the triggering of adaptive thinking, the mode turned on by `thinking: {type: "adaptive"}`, responds to prompting. After any such edit, measure performance to see its effect.